**My runbook says workspace files are only at risk after we unpause. We host Claude Managed Agents on Kubernetes and skipped the last upgrade. Is the runbook still accurate for us?**

Verify it before relying on it. On a Kubernetes deployment of self-hosted Claude Managed Agents that doesn't run the latest release, the operator should check whether the `dispatcher.retentionDays` setting can delete files during a pause, and not only after it.

Until you have that answer for your release, copy any `/workspace` files you need, either from the running pod or from the `workspace-<sandbox-name>` volume mounted read-only. The runbook should also note that terminated, archived, and deleted sessions can lose their volumes at any time, even while the agent is paused.